Inside a furniture manufacturer, purchasing staff use a small tool on the Claude API to compare supplier quotes. Nobody outside the company touches it. The tool's maintainer hears that some businesses label their traffic so that Anthropic can tell customers apart, and wonders whether the same work belongs on the backlog.

The feature in question is user profiles, and the need for it depends on who the requests are for. If only your own company uses Claude, you don't need user profiles, so this tool can stay as it is. The answer would change if the manufacturer sold the quote tool to other businesses. Those buyers would be end customers using Claude through its product, and without user profiles one buyer's usage could lead to a restriction or a ban on the whole organization.